Organization settings > Organization and access shows the number of available seats in a Claude organization. It is the place to check when users are assigned correctly in the Identity Provider and appear in the SCIM directory but are not being added to Claude as members. The administrator verifies that enough seats are purchased and available to add those people, and purchases additional seats if needed. SCIM directory sync is available in Claude on Enterprise plans.